Where do vault credentials live on a self-hosted Claude Managed Agents server? They stay in the database if no secret manager is configured. They can be held in a secret manager from AWS (`aws_secrets_manager`), Google Cloud (`gcp_secret_manager`), Azure (`azure_key_vault`) or HashiCorp (`hashicorp_vault`) instead. The setting that takes one of those values is `secret_store.type`, which is unset by default and corresponds to the environment variable `CMA_SECRET_STORE__TYPE`.